**Q: What does Anthropic's xlsx skill depend on, and should a script start by installing anything?**

Anthropic's xlsx skill relies on three pip packages, `openpyxl`, `pandas` and `markitdown`, plus LibreOffice, whose command is `soffice`. The skill states that the three packages are preinstalled, so nothing needs to be installed up front. An install is called for only if an import fails or the `markitdown` command is missing, and then only for the missing package.

LibreOffice, which recalculates the formulas in a workbook, is configured automatically for sandboxed environments through the skill's `scripts/office/soffice.py` file.